Better accuracy and more efficient token use in web-backed answers come from one mechanism in the Claude API's server-side web tools: Claude 4.6 and later models, including Fable and Mythos, write and run code that sifts search results ahead of their entry into the context window. The tool version matters as much as the model, since support begins with `web_search_20260209` for web search and `web_fetch_20260209` for web fetch and continues in later versions. The name of the mechanism is dynamic filtering.